**`ANTHROPIC_DEFAULT_HAIKU_MODEL`**

`ANTHROPIC_DEFAULT_HAIKU_MODEL` is the Claude Code environment variable that names the model to use for the `haiku` alias or for background functionality. The `haiku` alias selects the fast and efficient Haiku model for simple tasks. Set the variable to a full model name or your provider's equivalent identifier. It supersedes `ANTHROPIC_SMALL_FAST_MODEL`, an older variable that is deprecated.